A mother whose teenage son was recently diagnosed with epilepsy wants to ask questions late at night, but she worries that a chatbot will make something up and sound sure of it. The Epilepsy Foundation built its public assistant, Sage, around that concern. Sage is an AI epilepsy assistant powered by Claude, and it answers only from the Foundation's medically reviewed content. When Sage does not have an answer, it tells the person so rather than guessing. For the mother, this means that a reply either rests on material the Foundation has reviewed or states plainly that no answer is available. The organization behind Sage is a nonprofit that serves people with epilepsy across the United States, and its mission is to ensure that no one faces epilepsy alone.